A finished link review for the Claude Cookbooks is meant to appear as a comment on the pull request. To put it there, Claude is instructed to run the GitHub CLI's `gh pr comment` with the pull request number and the review text:

```
gh pr comment $PR_NUMBER --body "your review content"
```

The placeholder "your review content" is where the review's text belongs. This posting step is the last instruction in `.claude/commands/link-review.md`, the link-review command of anthropics/claude-cookbooks.